A public client in Sign in with Claude (beta) has no client assertion, the short-lived JWT that an identity provider issues to authenticate an app. When it makes a pushed authorization request to `auth.claude.com`, it omits both `client_assertion_type` and `client_assertion`. In Python with `httpx`, where `AUTH` is `"https://auth.claude.com"`:

```python
response = httpx.post(
    f"{AUTH}/v1/oauth/par",
    json={
        "response_type": "code",
        "client_id": CLIENT_ID,
        "redirect_uri": REDIRECT_URI,
        "scope": "openid email",
        "state": state,
        "nonce": nonce,
        "code_challenge": code_challenge,
        "code_challenge_method": "S256",
    },
)
```